**Q: Give me a rule of thumb for choosing sandbox networking in self-hosted Claude Managed Agents on Kubernetes.**

Look at what your agents' commands need, then set `egress.mode` in `cma-values.yaml` to the narrowest value in which those commands still work:

- **No network:** `closed`, which is the default.
- **Only certain hosts:** `gateway`.
- **The whole internet:** `publicInternet`. Reserve it for agents that handle neither sensitive data nor untrusted content.

The reason to go narrow is prompt injection. An injected prompt can make an agent send data to any address that its sandbox can reach, so each reachable address is a possible destination for that data.